**Q: What does "Rigor" measure in the k12-teacher-skills evals?**

Rigor criteria, the R bucket in the P/R/O/M framework used by Anthropic's k12-teacher-skills rubrics, evaluate whether an output maintains grade-level cognitive demand. They are designed to catch any downward drift in the intellectual work students are asked to do. The evals README names three specific checks in this bucket: grade-level access for all students, critical thinking demanded, and student agency. Because criteria score independently, a failing `R2` says something specific about cognitive demand rather than just marking the output as "bad."